# Code review: a reply reader for a self-hosted Managed Agents session

The Python SDK function under review sends a message to a session on a self-hosted Claude Managed Agents server and prints the answer. The `message` argument is a `user.message` event.

```python
def ask(client, session_id, message):
    client.beta.sessions.events.send(session_id, events=[message])
    with client.beta.sessions.events.stream(session_id) as stream:
        for event in stream:
            if event.type == "agent.message":
                for block in event.content:
                    if block.type == "text":
                        print(block.text, end="")
            elif event.type in ("session.status_idle", "session.error"):
                break
```

**The send comes too early.** An event stream carries only what happens after it opens, so events produced between the two calls are missed. Move `send` inside the `with` block.

**Not every idle event ends the turn.** When `stop_reason.type` is `requires_action`, the session has paused for a tool call, and the loop should go on reading.

**An error is not a reason to quit.** The server can retry a failed model call and still finish the turn. Print the message, allow for a missing `event.error`, and continue.

**Termination is unhandled.** `session.status_terminated` should end the loop.

```python
def ask(client, session_id, message):
    with client.beta.sessions.events.stream(session_id) as stream:
        client.beta.sessions.events.send(session_id, events=[message])
        for event in stream:
            match event.type:
                case "agent.message":
                    for block in event.content:
                        if block.type == "text":
                            print(block.text, end="")
                case "session.error":
                    error_message = event.error.message if event.error else "unknown"
                    print(f"\n[Error: {error_message}]")
                case "session.status_idle":
                    if event.stop_reason.type != "requires_action":
                        break
                case "session.status_terminated":
                    break
```

Two limits remain. Callers must wait for the session to be idle before calling `ask`, because the end of an earlier turn can break the loop before the new reply arrives. The function also never reconnects, and the server can close a stream that has gone 10 minutes without an event, even while the agent is busy.